An active user, in the Claude Enterprise Analytics API, is a user who meets any one of three conditions on a given day. The first is sending at least one chat message in Claude. The second is having at least one Claude Code session, local or remote, that is associated with the Claude Enterprise organization and included tool use or git activity. The third is having at least one Cowork session with tool use or message activity.